**How an MCP server signals tool support and change notifications**

To learn whether a Model Context Protocol (MCP) server offers tools for a model to invoke, and whether it will send notifications when the list of those tools changes, a client looks at the server's declared capabilities. In MCP 2026-07-28, a server that promises such notifications declares:

```json
{"capabilities": {"tools": {"listChanged": true}}}
```

The inner flag that answers the notification question is `listChanged`. The entry that holds it, mandatory (a MUST) for every server with tool support, is the `tools` capability.